Silence in the middle of a streamed Claude Messages API response is expected when the request includes a search tool. If the last thing received was a search query and no results have come yet, the search is running. Events resume with the search results once it is done. An application could fill this interval with a "searching" indicator built from the query it just received. The pause is part of how streaming works with the web search tool, `web_search`.